**`files` and `omitted_files` show what an archive holds**

`files` and `omitted_files` are two fields of `files.json`, the index in a ZIP archive from the Claude Compliance API's Artifact version download (`GET /v1/compliance/apps/code/artifacts/{artifact_id}/versions/{version_id}` with `multi_file_format=zip`). The first shows which of the version's files the archive holds, and the second shows which it leaves out. Reading them matters because an archive can omit some files, or all of them, while the response is still `200`. An archive that holds no file has no `files/` folder.